**Q: I've been assuming that the Claude Code sandbox looks inside HTTPS traffic, so my domain allowlist in the Python Agent SDK can't be dodged. Is that right?**

No. The built-in sandbox proxy enforces the network allowlist based on the requested hostname. By default it doesn't terminate or inspect TLS traffic, so techniques such as domain fronting can potentially bypass the allowlist. Domains you list under `allowedDomains` in `SandboxNetworkConfig` (the `network` part of the sandbox settings) are subject to this limit.

If hostname checking isn't enough for your setup, you can configure a TLS-terminating proxy, meaning one that ends the encrypted connection itself. Claude Code's secure deployment guidance explains how to configure it, and the sandboxing security limitations guidance has more detail on the weakness.